At a small nonprofit, Amara is the only person who writes code for the volunteer sign-up app. Before each release she runs down a handwritten checklist of security mistakes that she once copied from a conference talk. She knows she skips steps when she is tired, and no colleague is around to catch what she misses.

Claude Code offers automated security reviews, which suit her situation because the review is automated and doesn't rest solely on a manual pass. Claude Code is Anthropic's way to use Claude in the terminal to write, review, and ship code, and security review is one of the things it offers. Amara can start with the Claude Help Center article "Automated security reviews in Claude Code."